**Decision guide: does "Claude Code for Data Engineering" cover your problem?**

Anthropic's on-demand webinar "Claude Code for Data Engineering", hosted on claude.com, shows how the company's data engineering team passes much of its reactive work to Claude. It includes demos of the Claude Code workflows that team uses daily, along with a walkthrough of failure modes to watch for. The cases below match three common needs to lessons that the webinar says it teaches.

**If a data pipeline has failed and the cause is unknown.** The relevant lesson is failure analysis. The webinar teaches how to analyze a pipeline failure with Claude as the investigator. It pairs that with a second skill, orchestrating class-wide remediation through Claude, where the fix addresses the class of problem and not only the one instance.

**If known pain points keep getting past code review.** Look to the lesson on automated review bots. These bots are created with Claude and encode the pain points a team already knows about. The intended result is that violations are caught at PR time, that is, at the pull request stage.

**If requirements or designs need to be written down.** The documentation lesson applies. It covers constructing requirements and design documentation through iterative dialogue with Claude. The documents are structured for two kinds of reader, human teammates and Claude sessions, so that either can act on them.

Claude's role differs across the three cases: it investigates and carries remediation in the first, helps create the bots in the second, and serves as dialogue partner in the third.